# Design note: what an MCP implementer can plan against

A team building on the Model Context Protocol (MCP) can rely on several rules about how specification features are retired.

The first is an unambiguous status. Every feature is Active, Deprecated, or Removed, and never more than one of these. Active means that the feature is part of the Current specification revision and is built according to its normative requirements.

The second is a usable destination. If the deprecation SEP (Specification Enhancement Proposal) names a replacement in its migration path, the replacement must be Active in the revision in which the deprecation takes effect. It may be brand new, because the replacement and the deprecation are allowed to arrive in one revision.

The third is time. The SEP sets a minimum deprecation window of at least twelve months, and the earliest removal is the first revision released as Current on or after the window ends. The exception is expedited removal for an active security risk, which needs Core Maintainer approval and must still allow at least ninety days.

The fourth is visibility in the specification's `changelog.mdx`, where "Deprecated" and "Removed" are standing headings beside Major, Minor and Other.

The fifth is visibility in code. After the deprecating revision is released as Current, Tier 1 SDKs must mark the affected API surface in their next release with the language's native mechanism, for example:

| Language | Marker |
| - | - |
| Java | `@Deprecated` |
| .NET | `[Obsolete]` |
| TypeScript | `@deprecated` JSDoc |
| Go | `Deprecated:` doc convention |

Where the mechanism permits, the marker cites the deprecation SEP and the earliest removal date.